Requests from a farm-equipment dealer's parts-lookup agent are reaching the dealer's own tool server, and the access log shows them carrying no token at all. The developer had expected that a missing login would mean no connection attempt.

Claude Managed Agents behaves differently. It looks for a vault MCP credential, a stored token keyed by `mcp_server_url`, that matches the URL of the MCP (Model Context Protocol) server the agent declares. If nothing matches, the connection is attempted unauthenticated. Tokenless requests are therefore a reason to compare the `url` in the agent's `mcp_servers` entry with the credential's `mcp_server_url`. A different path, subdomain or non-default port prevents a match, while host casing, a trailing slash or an explicit default port does not. The developer should also confirm that the vault was passed in `vault_ids`, which can be set only at session creation.